**Q: Environment key on Google Cloud? My Managed Agents sandbox worker will run against Claude Models on Google Cloud (Anthropic managed).**

The worker doesn't use one there. On Claude Models on Google Cloud (Anthropic managed), you write your own worker for the Claude Managed Agents self-hosted sandbox, and it uses Google Cloud credentials instead of the environment key.

Since the worker is your code, returning results is also your job. A custom tool is a tool your own code runs: the agent emits an `agent.custom_tool_use` event and waits. Have your worker send each custom tool's result as a `user.custom_tool_result` event. It should also act on each call's permission outcome. Claude Managed Agents is a beta feature.